**Q: Build commands for the Zoom Video SDK Linux session-join bot? And where does the binary land?**

It's a CMake build. The Video SDK Linux session-join example in the partner-built Zoom plugin (Anthropic's knowledge-work-plugins repository) creates a `build` directory, configures the project from there and compiles it:

```bash
mkdir build && cd build
cmake ..
make
```

The executable is called `ZoomVideoSDKBot`, and it is run from the `bin` directory, which the example reaches from `build` with `cd ../bin`. Its CMakeLists.txt puts the binary there through this target property:

```cmake
RUNTIME_OUTPUT_DIRECTORY ${CMAKE_SOURCE_DIR}/bin
```

In the example's order, the SDK archive is extracted and the Qt5 libraries are copied and symlinked before these build commands run.